**Your own server certificate** is the certificate option that every `kubectl apply` install of the Claude Enterprise MCP tunnel stack uses. Under it, you set the expiry dates for both the server certificate and its certificate authority (CA). You also carry out the upkeep: renew the certificate and replace its CA before each date. The checks for the stack's daily renewal are skipped with this option.